**Will Claude pick up the keywords embedded in my image files?**

*Our asset library writes titles and tags into each JPEG's metadata. I expected Claude to use them when I send the files through the Claude API, but its descriptions never mention them.*

That's expected. Metadata from an image isn't parsed by Claude and doesn't reach it at all, so embedded titles and tags can't influence the answer. If that information matters, read it in your own code and pass it as a `text` block in the same `user` message. In Python, for example, place this after the `image` block:

```python
{"type": "text", "text": "Tags: harbor, sunrise. Describe this image."}
```